**Every installed plugin is missing from a Claude Code session**

When the symptom isn't one broken mod but a Claude Code session in which not a single installed plugin loads, check the command that launched the session. A startup flag explains this pattern, and the remedy is to start a new session without it. The flag to remove is `--safe-mode`.